**Configure Memory: one memory across assistants**

Configure Memory is a plugin listed in the Claude marketplace on claude.com. Its listing carries the tagline "Portable memory you own, across your AI assistants" and describes Configure as one memory that goes with a person between AI assistants. The memories and preferences a person has saved are held in what the listing calls a Configure profile.

Portability is the central idea. According to the listing, a user can bring memories and preferences over from ChatGPT and other assistants, with the result that Claude knows how the user likes to work from the first conversation. That transfer does not happen inside Claude. Memories from other assistants come in when the user sets up an account on configure.dev, which makes the import part of account setup and not something requested of Claude in a chat.

The listing describes two ways that Claude draws on the profile. The first is showing it: a user asks Claude what is in their Configure profile, and Claude displays it. The second is searching it: when the user wants help that depends on something they saved, Claude can search the profile for that item. The two serve different purposes. Someone who has just created an account and wants to know what the profile holds would ask to see it. Someone whose request relies on a preference saved earlier is in the situation that search is meant for.